The word "Enter" keeps showing up inside the message box of a customer-support web console instead of the reply being submitted. The developer had routed all keyboard calls to a single function that writes out characters.

Claude's browser use tool (`browser_toolset_20260801`) separates the two jobs, and the executor in your application must do the same. `type` enters its `text` as a literal string at the current focus. `key` reads its `text` as keys to press, in one of three forms: a single key (`"Enter"`), a chord joined with `+` (`"ctrl+a"`), or a space-separated sequence (`"Backspace Backspace"`). It also takes an optional `repeat` from 1 to 100, default 1. This `key` input presses Backspace five times:

```json
{ "text": "Backspace", "repeat": 5 }
```

The API doesn't enforce the `repeat` range, so validate it yourself. Sending a customer message is consequential, so have a human confirm it first.